**What the secret manager option stores**

The secret manager option changes where self-hosted Claude Managed Agents keeps the secrets of new vault credentials: they go to your own secret manager and not to the server's database. It's optional and unavailable on the hosted service. Be aware that a secret can remain after an archive or delete request if deletion in the manager fails or the manager keeps deleted secrets.